The ingress/egress graph, the claude-tag-oncall plugin's chart of traffic in versus out at a boundary such as a region pair or a load balancer, marks the spike window. Where a quota or capacity limit exists, the graph also draws it as a labelled line. The plugin's charts reference gives the reason in these words: "headroom is usually the question being asked."